Guests at a hotel lobby kiosk ask simple things, such as breakfast hours or checkout time, and then stand waiting for an answer. Ingrid, the developer, picked a Claude model without much thought and has since been trimming her page's loading code, with little effect on the wait.

Her model choice deserves a second look. The delay is latency, and according to the evaluation data in the Claude Cookbook guide "Retrieval augmented generation" (July 2, 2024), selecting the right Claude model for a use case's requirements is a key way to reduce it. Claude models differ in capabilities and in performance characteristics, so the aim is the best balance of speed and capability for the job.

Ingrid can list what the kiosk must actually handle, then choose the Claude model that meets those needs with the shortest wait.